**`/remove @Claude`**

Running this command in a Slack channel ends Claude Tag's presence there:

```text
/remove @Claude
```

Afterward Claude can neither read the channel nor post in it. The command is the step to take when quieting a thread or the channel hasn't been enough. Any member can run it unless your Slack admin restricts the command. Admins have additional options, extending to full removal of Claude from the workspace.